Stored Claude Haiku 5.5 conversations should go back to the Claude API through the account that originally produced them. This guidance is for developers who save conversations and would otherwise replay them through a different account. The reason lies in the `thinking` content blocks within the saved assistant turns: on Claude Haiku 5.5, they work only in the producing account or in an account linked to it. The choice is made per conversation, so an archive drawn from several accounts has each conversation returned to its own origin.